A clinical pharmacologist's draft says doses will rise "by 25%" when tolerated, and a colleague questions the wording. Section 6.1.2 of the FDA Clinical Protocol Template, shipped with the clinical-trial-protocol skill in Anthropic's anthropics/healthcare repository, sides with the colleague: where escalation applies, the dose escalation scheme and regimen are described "using exact dose, rather than percentages." The same passage asks for any minimum period required before a participant's dose might be raised to the next higher dose or dose range, and for the criteria that will determine escalations. It also says the protocol should specify whether a participant who is responding positively would progress to still higher doses. She replaces the percentage with listed dose levels, adds the waiting period and criteria, and states what happens for responders.